**Measuring time to first text in a Claude Managed Agents session**

A team wants to know how much sooner users see words when live previews are enabled on a Claude Managed Agents (beta) stream. Without previews, the first visible text is the buffered `agent.message`, which is emitted only after the model request that produced it has finished. With previews, fragments of that text arrive earlier in `event_delta` events.

The fixed event order of a normally completing turn supplies the measurement points:

`session.status_running` -> `span.model_request_start` -> `event_start` -> zero or more `event_delta` -> buffered `agent.message` -> `span.model_request_end`

Record the arrival of `span.model_request_start`, of the first `event_delta`, and of the buffered `agent.message`. The gap between the last two is the wait that previews remove. The script must allow for a turn with no deltas at all, and for errored or interrupted turns, where the buffered message may be missing.

Timestamps for the preview events have to come from the client's own clock. `event_start` and `event_delta` have no `processed_at` field, and no `id` of their own. To tie the readings to one reply, use the identifier of the previewed event, which has the same value in `event_start.event.id`, in `event_id` on every delta, and in the `id` of the buffered message.

If the measured gain turns out to be too small to justify the extra rendering code, the team can skip the feature safely. Previews are opt-in, the buffered `agent.message` is the authoritative record either way, and a client that ignores preview events still receives a complete and correct stream.